Working with a user's own instance of Langfuse, the open-source LLM engineering platform, from Claude Code happens through a command-line tool called `langfuse-cli`. For documentation, the latest Langfuse docs are fetched automatically. Both behaviors are part of the Langfuse plugin, which is listed in the Claude plugin marketplace on claude.com and is driven by natural-language requests to Claude.